"Building Effective Human Agent Teams (Beta)" is a course on Claude Academy with two aims. It explores what a team gains by moving from single-player AI to multiplayer AI, and it teaches how to get a team ready for that move. Single-player AI is the familiar mode in which a person asks AI for help completing tasks and treats it as a trusty assistant. Multiplayer AI looks more like building a team made up of both humans and agents.